**Q: Go developer here. Our client disables thinking for Claude Opus 5, and I want to start varying effort mid-conversation. Will those two coexist?**

They won't. Claude Opus 5 returns a 400 error for a per-message effort change when the request includes `thinking: {"type": "disabled"}`, and Claude Haiku 5.5 does the same. The message says that effort cannot change when thinking is disabled. To use the beta, either send `thinking: {"type": "adaptive"}` or omit the field, which is spelled `Thinking` in Go and in C#. You also need the `mid-conversation-output-config-2026-07-01` beta header. Note one platform exception: on Amazon Bedrock, Claude Opus 5 answers a per-message effort change with `Extra inputs are not permitted`.